Holding Space together with Control or Option is a key combination that Claude Code 2.1.323 began to refuse on macOS. Additional system shortcuts, those that require a grant from the user, were added to what is refused in the same release. A user who sees such a chord turned down on a Mac is looking at this change to computer use in Claude Code.